**Q: I'm new to PE and trying the deal-sourcing skill from Anthropic's financial-services repo. What information should I have ready before it goes looking for companies?**

Start with the sector or industry you care about, because the skill tells Claude to ask for it during its discovery step. The skill's own examples are "B2B SaaS in healthcare" and "industrial services in the Southeast".

Claude is also told to work from five deal parameters: revenue range, EBITDA range (earnings before interest, taxes, depreciation and amortization), growth profile, geography, and ownership type. For ownership, the skill names founder-owned, PE-backed, and corporate carve-out. Its sample request combines several of these: "Find me founder-owned industrial services companies in Texas doing $10-50M revenue". The skill lives in the private-equity plugin of anthropics/financial-services.